**Decision Guide: Three Questions Behind Aura Intelligence's Choice of Claude**

Aura Intelligence, a workforce analytics startup, evaluated multiple AI models before selecting Claude in Amazon Bedrock to classify job titles. Anthropic's case study records its reasoning, which can be arranged as three questions for a team facing a similar choice.

**1. Which model is most accurate on the team's own task?**
Aura compared candidates directly. Its technical leader, Setareh Lotfi, said, "We ran four different models across competitors, and with Claude we had close to 94% accuracy." The company chose Claude for its superior accuracy and its contextual understanding. The figure describes Aura's own evaluation.

**2. How much engineering will the model need before it is useful?**
Engineering resources were limited at Aura, so high performance without extensive fine-tuning carried weight. In Lotfi's words: "We don't have as much engineering power these days. Something out of the box that solves the problem and doesn't need too many contexts and fine-tuning—that was the biggest evaluation gap."

**3. Does the platform fit the tools already in use?**
AWS services were already in place at Aura, in particular SageMaker for the data science stack. According to Lotfi, having Amazon Bedrock align with those existing tools reduced development complexity and enabled better collaboration between the data science and engineering teams.

For Aura, accuracy and low setup effort favored Claude as the model, and the fit with its AWS infrastructure was an advantage of reaching Claude through Amazon Bedrock.